To help people decide and act more quickly, Anthropic gave Claude a way to look through both the web and a user's own internal work context. Internal context here means material such as what a person keeps in Google Workspace. The Claude app feature that covers both kinds of information is called Research, and Anthropic introduced it on April 15, 2025.